A grants-tracking service has an agent sort hundreds of funding calls into "open" and "expired." Many agents share the reading, and each one must compare a deadline with today's date. The agent has no `bash` tool, so the developer can't rely on a shell command for the date.

The service uses dynamic workflows in Claude Managed Agents (beta), where the agent writes a workflow and starts a run of many agents. A run's agents don't know the date and time, so the system prompt should ask for it to be handed out:

```text
Take the current time inside the workflow and give the date and time to every agent.
```

Today the workflow can read the clock, which is why this works for an agent without `bash`. The time it reads is in UTC, and the API doesn't promise this ability.